**A custom routine that moved out of sight**

Oren wrote a Claude Code skill that checks his release notes, and its frontmatter (the settings block at the top of the skill file) contains `context: fork`. He used to wait for its result before typing anything else. After an update, the skill ran behind the scenes, which did not suit a step he wants to watch.

Claude Code 2.1.218 (July 22, 2026) changed skills with `context: fork` to run in the background by default. The opt-out is set per skill with `background: false`:

```yaml
---
context: fork
background: false
---
```

Oren adds that line to the release-notes skill alone. His other `context: fork` skills keep the background default unless he gives each of them the same line.